The cloud team at a game studio asks a developer for an exact list of outside identities before it opens a Google Cloud project to Anthropic. The project will hold the bucket for a player-support bot's Claude workspace, and the organization permits IAM grants only to its own members.

That restriction is domain-restricted sharing. With it on, customer-owned storage for Enterprise Frontier Safeguards (EFS, in beta), which keeps Sealed Safety Data in the customer's bucket, needs seven Anthropic service accounts allowed:

```text
anthropic-efs-ingest@anthropic-storage-us.iam.gserviceaccount.com
anthropic-efs-read@anthropic-storage-us.iam.gserviceaccount.com
anthropic-efs-maintenance@anthropic-storage-us.iam.gserviceaccount.com
anthropic-efs-media-erasure@anthropic-storage-us.iam.gserviceaccount.com
anthropic-efs-verify@anthropic-storage-us.iam.gserviceaccount.com
anthropic-efs-transcripts@anthropic-storage-us.iam.gserviceaccount.com
anthropic-efs-review@anthropic-storage-us.iam.gserviceaccount.com
```

Allowing them lets the Terraform setup file grant Anthropic access to the bucket; otherwise the apply stops with an error. In a policy, each address is preceded by `serviceAccount:`. The studio's own Cloud Storage service agent for that project must be allowed as well.